**Checking out only part of a monorepo for a Claude Code marketplace**

A plugin marketplace stored inside a monorepo may need only a few of the repository's directories. Claude Code can restrict its git checkout to directories you name when you add the marketplace. The option is `--sparse`, passed to `claude plugin marketplace add` and followed by one or more paths. Two source types support it, `github` and `git`, and no others do.

```bash
claude plugin marketplace add your-org/your-marketplace --sparse <paths...>
```